The address https://www.anthropic.com/claude-fable-5-mythos-5-system-card carries two model names because the system card published there belongs to both Claude Fable 5 and Claude Mythos 5. Anthropic issued one card for the pair. The two models also have the same specifications and pricing, although Claude Mythos 5 is offered separately for defensive cybersecurity workflows and only to organizations verified through Anthropic's verification programs, such as the Cyber Verification Program.